**Q: I have particular things I want every answer to contain. Can I tell the grader in the Bedrock course's PromptEvaluator what to look for, or is the grading fixed?**

You can guide it. In Claude Academy's "Claude with Amazon Bedrock" course, the `run_evaluation` method of the Python `PromptEvaluator` class accepts an `extra_criteria` argument, where you add criteria that guide the grading. The athlete meal plan example asks for a daily caloric total, a macronutrient breakdown, and meals with exact foods, portions and timing:

```python
results = evaluator.run_evaluation(
    run_prompt_function=run_prompt,
    dataset_file="dataset.json",
    extra_criteria="""
    The output should include:
    - Daily caloric total
    - Macronutrient breakdown  
    - Meals with exact foods, portions, and timing
    """
)
```

Here `evaluator` is the `PromptEvaluator` instance and `run_prompt` is the function that returns the model's response. For your own task, write your requirements in that string.